Hannah has written a JSON description of her remote MCP server and is wondering where to host it so that clients can find it. Her company also has three more servers that she'd like people to discover from the domain name alone. MCP Server Cards (SEP-2127), static JSON documents that describe a remote server before any protocol exchange, have a location for each need.

A single server publishes its card at its own MCP URL with `/server-card` appended. A domain can list several cards in an AI Catalog, a file at a well-known path:

```text
<mcp-url>/server-card
/.well-known/ai-catalog.json
```

Hannah puts each card at the first location, served as `application/mcp-server-card+json`, and lists all four in the catalog. Since version 2.21.0, the MCP Inspector web client can import from either location.